A consultation prompt is system prompt text that asks an executor model, the one running the loop, to call the Claude advisor tool (beta). It is the thing to try when the executor rarely consults its advisor. Success is not guaranteed: Anthropic tested its suggested prompt with Claude Sonnet 5.5 on 20 SWE-bench Pro problems and saw no clear difference. After adding such a prompt, repeat your measurement of the consult rate on your own tasks to learn whether anything changed.